An agent update in Claude Managed Agents was the fix for agents that set `speed: "fast"` on Claude Opus 4.8 once fast mode was removed for that model on November 30, 2026. To stay on the model, the update sends a `model` object that omits `speed` and repeats each setting to be kept. The update produces a new agent version. Putting that version to use takes the same changes as when a model is retired.